An engineer at a solar installation company copied the database connection string from the cluster's server values file to a jump host, password and certificate path included. She wants to load a backup for self-hosted Claude Managed Agents on Kubernetes into the `<database>_restored` database that's already created.

The string needs three edits. The database name changes to `<database>_restored`. The password comes out, because the command prompts for it. Any certificate path points at a copy on the machine that runs the command, which is the jump host.

Her `pg_restore` must also have the same major version as the database server. Then `age` decrypts the backup with its key and feeds the load:

```bash
age -d -i cma-backup.agekey cma_server-<old-version>.dump.age \
 | PGSSLMODE=require pg_restore -d '<connection-string-for-restored-database>' --no-owner --exit-on-error
```

The key and backup names are replaced with their real paths.